**Q: I'm new to this. In the records from clinical-note-extract, what do `span`, `location` and `unit` actually hold?**

A: These three fields, defined in Step 2 (Extract) of the clinical-note-extract skill in Anthropic's anthropics/healthcare repository, describe where an extracted value came from and how it was written. The `span` is the verbatim text from the clinical note, with enough context to be unambiguous, which typically means the phrase or sentence containing the value. The `location` is the section header of the note, an approximate line, or both. The `unit` applies to numeric values and holds the unit as written in the note. If the note stated no unit for the number, `unit` is null.